Assuming one thinking block per assistant turn is unsafe on the Claude API. With interleaved thinking, for example, a turn may contain several of them, and tool use is one case where a turn carries more than one content block. The distinction matters to anyone deciding how earlier thinking is kept or cleared, which is the job of `clear_thinking_20251015`, the thinking block clearing strategy in context editing (beta).